**Where's my ad money being wasted? Which PaidSync.ai skill answers that?**

Use ad-waste-finder, a skill in the Google Ads and Meta Ads Skills plugin by PaidSync.ai, listed in the Claude marketplace. PaidSync.ai says it finds where ad money is wasted and ranks the findings in dollars. The export it reads depends on the platform: for Google Ads or Microsoft Advertising it works from search terms exports, while for Meta or LinkedIn it works from ads exports. The listing gives "where am I wasting money" as an example of the kind of question the skill is meant for.